**"After every push" in Code Review for Claude Code**

"After every push" is one of the three per-repository review triggers in Code Review for Claude Code (Team and Enterprise plans, not available with zero data retention). It runs a review on every push to the GitHub pull request (PR) branch, catching new issues as the PR evolves. Claude auto-resolves threads when you fix previously flagged issues. This trigger runs the most reviews and costs the most.